**Do I need my own broken app to test the Sentry autofix quickstart?**

No, one is included. The `demo-app/` directory in the Sentry autofix quickstart for Claude Managed Agents is a buggy checkout service meant for trying the fixer on. It is a small Express app instrumented with `@sentry/node`, and its bug is real: any cart without a coupon code returns a 500.

That error gives you a Sentry issue to run through the quickstart's flow, in which a session reads the stack trace, reproduces the bug with a failing test in a clone of your repository, fixes it, and opens a pull request for you to review and merge.